**Edge cases in tres-tx-story: no token movements on the transaction, or no dollar prices. How are those handled?**

The TRES Finance plugin's tres-tx-story skill covers both. A transaction's children are its sub-transactions, each an individual token movement. If there are none, the skill has Claude show only the header and add the note "No asset movements recorded — the tx may be a failed or contract-only interaction."

Missing fiat values, meaning the USD equivalents of the amounts, are treated differently. The amounts still appear, just without USD figures, together with the note "USD value unavailable for some assets."